Plain-language questions about company spending can be asked inside Claude through a marketplace plugin. The topics it covers are expenses, corporate cards, balances, budgets, suppliers and subscriptions. That plugin is Payhawk, from the spend management company of the same name. Its page in the Claude marketplace is claude.com/marketplace/plugins/payhawk, and its tagline reads "Ask and act on company spend: cards, invoices, travel".